Stopping a particular workflow run in Claude Code 2.1.281 takes one key: put the pointer on the run and press `x`. Moving the pointer there can be done with j/k, the mouse, PgUp/PgDn or Home/End, and users who rebound `select:previous` or `select:next` find the arrows respect those rebinds. The `x` action belongs to `/workflows`, while the navigation improvements apply to both the `/workflows` and `/mcp` lists.